Images that disappear from an MCP-app widget once the host switches to its dark theme can be brought back with one rule:

```css
:root.dark .thumb { mix-blend-mode: normal; }
```

The selector applies only while the widget's root element has the `dark` class, and it returns `.thumb` images to normal blending. The `build-mcp-app` skill in Anthropic's mcp-server-dev plugin includes the rule in its theme CSS, with a comment naming the cause as the `multiply` value of `mix-blend-mode`.